**What does the Claude Security plugin's patch reviewer write when it finds nothing, and is there ever a reply without the count line?**

Under the plugin's patch review brief, a reviewer that finds no attack path ends its reply with this line and puts no numbered line above it:

```
PATHS: 0
```

The `PATHS:` line, which gives the number of attack paths found, normally closes every reply, with one exception. If the `STAGED` command is refused before the script runs, the reviewer has not seen the change. In that case it gives no `PATHS:` line at all and says that the call was refused. A refused call is therefore reported differently from a review that looked at the change and found no path.